An `mcp_servers` entry in a Claude Managed Agents (beta) agent definition has `type`, `name` and `url`, and no authentication. It identifies an MCP (Model Context Protocol) server. Credentials for the server's URL are kept in a vault, a credential store that the session attaches through `vault_ids` when Python code creates it.

```python
# Passed to client.beta.agents.create: no auth here
mcp_servers = [
    {"type": "url", "name": "my-tools", "url": "https://my-mcp-server.example.com/sse"},
]

# The session attaches the vault
session = client.beta.sessions.create(
    agent=agent.id,
    environment_id=environment.id,
    async_tools={"type": "enabled"},
    vault_ids=[vault.id],
)
```